`/ai-governance-legal:matter-workspace` manages matter workspaces in the `ai-governance-legal` plugin from Anthropic's claude-for-legal repository. It is for multi-client private practice only.

```
/ai-governance-legal:matter-workspace
```

Its options are new, list, switch, close and none. Each client or matter is isolated so that context does not leak across them.